**`external_key_id` in `anthropic_workspace`**

`external_key_id` is a String attribute of the `anthropic_workspace` data source in the Anthropic Terraform provider, where it is read-only. It holds the ID of the customer-managed encryption key (CMEK) configuration to use for the Workspace. When the field is set, data stored for that Workspace is encrypted with the referenced key. Setting it requires CMEK to be enabled for the organization, and the key configurations themselves are created with the External Keys API.